# Decision guide: Interest Group or Working Group in MCP governance

SEP-1302 (created 2025-08-05, status Final) gave the Model Context Protocol (MCP) community two kinds of group instead of one. It rejected a single Working Group concept after regular tension over whether particular groups really were working groups and how maintainership would work. Its suggested migration path shows how topics were sorted; it is a historical record and omits later changes.

**The topic needs discussion and has no deliverable yet: Interest Group.** Interest Groups were made explicitly discussion-oriented, maintainer involvement was optional, and they carried no formal expectation of deliverables. Transports and Security from the Steering side were placed here. So were `ui`, `enterprise` and `hosting` from the Community Working Groups, the last two with a proposal requested to start.

**The topic has a solution to push forward: Working Group.** A well-defined Working Group was expected to deliver, in the form of SEPs or community-owned implementations. Among the Community Working Groups, `search-tools` (tool-filtering) was placed here, as was `model-awareness`, which was to be asked for a proposal to start.

**The topic has both: an Interest Group alongside Working Groups.** The Steering Auth group was to become an Interest Group plus four Working Groups: client-registration, improve-devx, profiles and tool-scopes. Security might similarly have gained a Security Best Practices WG, though that was offered only as a possibility.

**The topic resembles an existing group: draw the boundary first.** The motivation given for `enterprise` sometimes sounded like another flavor of `hosting`. A distinction was ultimately settled on that showed one was not a direct subset of the other, and the migration path listed them as separate Interest Groups.